Emeka is building an internal code-review bot on top of Claude Code. His program must approve tool use, control the environment of the process it starts, track refused actions, cancel work midway and search folders outside the main one.

The Claude Code SDK, the kit for driving Claude Code from a program, gained these abilities over three releases. Version 1.0.59 added tool confirmation through the `canUseTool` callback and allowed specifying env for the spawned process. Version 1.0.77 added session support and permission denial tracking. Version 1.0.82 added request cancellation and a new `additionalDirectories` option to search custom paths.

Emeka's bot uses `canUseTool` for approvals and `additionalDirectories` for the extra folders, and it needs 1.0.82 or later for the full set. In version 2.0.0, the Claude Code SDK was renamed the Claude Agent SDK.